A C# developer writing a worker for an apartment-moving checklist agent needs to hand a credential to each container. His first draft writes it to a file on a volume that every container mounts, and prints it at startup to confirm that it arrived.

Both habits break the handling rules for self-hosted sandboxes on Claude Managed Agents (beta). The value is the per-session credential that a claimed work item can carry, called `Secret` in C# and Go and `secret` otherwise. The worker uses it in place of the environment service key, and memory store access requires it.

It should go only into the sandbox that serves that particular session. He removes it from the shared volume, checks that no image contains it, and deletes the print statement, since this value must never be logged.